**`has_more` and `next_page` in List RBAC Groups**

`has_more` and `next_page` are the pagination fields in the response of the Claude API's List RBAC Groups endpoint, `GET /v1/organizations/rbac_groups`, which only Claude Enterprise organizations can use. `has_more` is a boolean that indicates whether there are more results in the requested page direction. `next_page` is a token, either a string or null, to provide as the `page` query parameter in the subsequent request. Anthropic's example response ends with these values:

```json
"has_more": false,
"next_page": "eyJjdXJzb3IiOiAicmJhY19ncm91cF8wMSJ9"
```